Text hidden in a picture can be written to steer the model, and a picture from a Model Context Protocol (MCP) server reaches a model such as `claude-opus-5-6` ahead of any inspection by application code. For that reason, untrusted servers should stay disconnected when charts or screenshots are requested through the Messages API's MCP connector. The capability is in beta. A Python call to `client.beta.messages.create` with `mcp_servers` and an `mcp_toolset` turns it on by naming a single MCP beta header: `betas=["mcp-client-2026-11-21"]`.